**Two values of `role` compared: company perspective and investor perspective**

In the funding-digest skill of the S&P Global plugin, which builds a single-slide deal flow digest from S&P Global Capital IQ data, funding rounds come from the tool `get_rounds_of_funding_from_identifiers`. Its `role` parameter sets the side of the deal from which the identifiers are viewed.

| | `company_raising_funds` | `company_investing_in_round_of_funding` |
|---|---|---|
| Perspective | Company | Investor |
| Question answered | "What rounds did X raise?" | "What did investor Y invest in?" |
| When the skill uses it | Almost always, for deal flow digests | Only when specifically analyzing an investor's portfolio activity |

The skill calls this parameter critical because a mistake gives no warning. The wrong role silently returns empty results.

The standard call for a digest uses the company role:

```
get_rounds_of_funding_from_identifiers(
    identifiers=[batch],
    role="company_raising_funds",
    start_date="YYYY-MM-DD",
    end_date="YYYY-MM-DD"
)
```

An empty response to this call is not accepted as final for a company that is expected to have activity. The skill directs Claude to retry with the legal entity name or an alternate identifier, and to log the company as "no data" only once the fallbacks have been exhausted.